For an internal QA bot that walks through a checkout flow, you wrote a helper that glues a list of open tabs onto every result string, plus logic to skip the list when it matches the previous one. With the browser use tool (`browser_toolset_20260801`), both pieces should go.

Send a structured `browser_state` block beside your text, and let the API render the `Tab Context` footer that Claude reads. Don't write the footer text yourself.

```json
[
  { "type": "text", "text": "Clicked element ref_5." },
  {
    "type": "browser_state",
    "tabs": [
      { "tab_id": "tab-1", "title": "Cart", "url": "https://example.com/cart", "active": true }
    ]
  }
]
```

The API also deduplicates the footer: identical tab state isn't rendered again on later results. Populating the block liberally therefore costs nothing, and your own comparison logic is unnecessary. Keep the block off results with `is_error: true`.